`fallback-credit-2026-07-01` works as a single cross-platform setting for fallback credit, the Messages API beta in which a refusal returns a token that lowers the cost of retrying on another model. The header is listed for the Claude API, Claude Platform on AWS, Microsoft Foundry, Amazon Bedrock, Amazon Bedrock (bedrock-runtime) and both the Anthropic managed and Google managed Claude Models on Google Cloud. Send it twice per redemption: on the first request, and again on the retry that carries `fallback_credit_token`. Supported models still vary by platform.